Mei copied the example `expense-reports` plugin to learn the format. When she asks Claude Code to file a receipt, Claude says it can't reach the server. She suspects a typo in her skill.

The `/mcp` command in Claude Code shows the connection state of a plugin's MCP server, so it is the place to look. Her plugin's connector, the entry in `.mcp.json` that references a remote MCP server by URL, is still the example:

```json
{
  "mcpServers": {
    "expenses": {
      "type": "http",
      "url": "https://mcp.example.com/mcp"
    }
  }
}
```

Running `/mcp` in the session shows the `expenses` server as failed. That result is expected, because no server exists at `mcp.example.com`. It also explains Claude's report when the skill calls the server's tools. Mei can replace the URL with her own server's address or leave `.mcp.json` out.